Always include Admins and Owners is a checkbox that appears when configuring support contacts on the Claude Enterprise plan. Support contacts are the members who can open tickets with Anthropic's human support team. Checking the box extends human support to all of the organization's Admins and Owners, and unchecking it removes human support access for Admins and Owners.